**The `scope` values of an introspected token (MCP)**

The `scope` values in a token introspection response should be passed on to the Model Context Protocol (MCP) SDK rather than used as grounds to reject the token. If a required scope is absent, the SDK answers with a `403` challenge, which lets the client go and request that scope. An MCP server that rejects the token during verification because of a missing scope produces a `401` instead.